The `user.interrupt` event is the second step, not the first, in recovering a Claude Managed Agents self-hosted session from a memory store mount error. The symptom is a session that goes `idle` with `requires_action` and no error event shortly after a worker claims its work. Fix the worker host first, using the log line from the SDK `EnvironmentWorker` (Python, TypeScript, Go) as a guide. Then send `user.interrupt`: the work is re-queued, and the next claim retries the mount.